Twelve JSON schemas into a home-made set of mouse and keyboard functions, the developer of a school timetable assistant realizes that magnifying small text on screen still isn't covered.

None of those schemas are needed with the computer use tool on Claude Platform. A single `{"type": "computer_toolset_20260801"}` entry in the request's `tools` array gives Claude 17 member tools, the individual actions inside the toolset. They include `screenshot`, `left_click`, `type` and `zoom`. In Python:

```python
client = anthropic.Anthropic()

response = client.messages.create(
    model="claude-opus-5-6",
    max_tokens=1024,
    tools=[{"type": "computer_toolset_20260801"}],
    messages=[{"role": "user", "content": "Move Tuesday's chemistry class to room 14."}],
)
```

This request needs no beta header. The application still has to carry out each call in an environment that the developer controls. The model must support the toolset; Claude Sonnet 4.6, for example, works only with the earlier `computer_20251124` version.